**Anthropic's IPv6 address range as of July 2024**

One of the 100 evaluation questions in the Claude Cookbook's RAG (Retrieval Augmented Generation) guide concerned which IPv6 address range Anthropic used. As recorded in that guide, dated July 2, 2024, the answer was `2607:6bc0::/48`. Claude 3 Haiku's response matched the reference with no difference in wording or substance, and Claude 3.5 Sonnet graded it true.